**Q: Has anyone got the Claude Cookbook's hosted research agent (Claude Agent SDK, Python) running on Daytona? I've built the Docker image but don't know what to call next.**

Create a sandbox from the image, then run the entrypoint in it. With the image from the "Hosting your agent" notebook's `hosting/Dockerfile` named `research-agent`, the Python code is:

```python
from daytona import Daytona, CreateSandboxFromImageParams
sbx = Daytona().create(CreateSandboxFromImageParams(image="research-agent"))
sbx.process.exec("./hosting/entrypoint.sh serve")
```

Both `Daytona` and `CreateSandboxFromImageParams` come from the `daytona` package. The `serve` argument starts the agent's HTTP server, and the deployment exposes port 8000 and gives you a URL. For session persistence, mount something at `/data`.